When a contract comes back marked up by the other side, two questions follow: what changed, and which changes cannot be accepted. Both fit in one prompt to Claude inside Microsoft Word: "What did the counterparty change, and which revisions are dealbreakers?" Anthropic lists this under legal contract review for Claude for Word, its add-in for Pro, Max, Team, and Enterprise plans. The answer is not a replacement for legal judgment, and the add-in should be used only on trusted documents, because tracked changes and comments in external files can carry hidden malicious instructions.